**Same person, same app, different outcome**

A translation group has one Claude Enterprise organization for subtitling and another for interpreting. Its developer logs a linguist out through the subtitling side, then finds that a glossary app connected through the interpreting side still works.

With the Admin API member sign-out (beta), the fate of an OAuth token, the credential that a connected app holds, depends on whom it was issued for:

| Issued for | Result |
| --- | --- |
| The calling organization | Ended |
| Another organization | Works until the request is sent there, with that organization's key |
| The person's account | Keeps working; this request can't end it |

The developer repeats the call using the interpreting organization's own `write:members` key. The person has the same `id` in every organization, so this Python SDK line doesn't change:

```python
client.beta.organization.users.sign_out("user_01AbCdEfGhIjKlMnOpQrSt")
```